**I've built workflow automation for years, and I assume the Cox and Accenture go-to-market pilot is a scripted flow with people driving the key steps. Is that about right?**

That is not how it was designed. Anthropic's June 29, 2026 case study says the team chose not to script every step of the pilot, which runs from a prospect's first signal to contract close. The agent was given room to define its own process. It tunes itself against goals like qualified-opportunity conversion and velocity, and persistent memory lets it carry lessons forward.

People still have a role at Cox Communications, though it is not running the funnel. Their job in the pilot is to validate, oversee, and audit it.